**Claude Code shows a bare `Could not update your spend limit` with no reason at all. Did I enter a bad amount?**

Not necessarily. Claude Code shows that generic form when a failure, such as a dropped connection, comes with no reason from the server. Retry, because the failure may be transient.

Your version affects what you see. Before v2.1.216, Claude Code showed the generic form for every failure, so on those versions the missing reason tells you little. On v2.1.327 or later, the generic form starts `Could not remove your spend limit` when you remove the limit.

If retrying keeps failing, make the change from your claude.ai billing settings in the browser.